A theater company's developer is adding an "is it still in use?" column to a cleanup report for Claude's newer, single-conversation projects, and needs to know what each row contains.

The Claude Enterprise Analytics API reports the new projects experience at `/v1/organizations/analytics/projects`. It takes the same query parameters as the classic project usage endpoint, `/v1/organizations/analytics/apps/chat/projects`, with these differences:

- `project_id` starts with `chan_` instead of `claude_proj_`, and the `project_id` filter takes `chan_` IDs only.
- `distinct_session_count` replaces `distinct_conversation_count`.
- `project_status` is `active` or `archived`, and `null` for a deleted project.
- `project_name` is `null` for a private project, a deleted project, or a project with no name.

The new column should come from `project_status`. A missing name does not show that a project was deleted, since private and unnamed projects also have a `null` name; the report can display the ID for those rows.